Claude acting as an agent can recognize when it needs additional information before using a tool. Claude Academy's course on Claude with Google Cloud's Vertex AI illustrates this with its datetime agent. When asked "When does my 90-day warranty expire?", Claude first asks the user when they obtained the warranty. It then uses that answer with `add_duration_to_datetime`, the tool that adds time to a given date, to calculate the expiration date.